# An App Owner's Questions at the End of a Quality Hill-Climb

You asked for a `/claude-api hillclimb` run to raise the quality score of your Claude-powered app, and a diff and report have arrived.

**Must I take the whole diff?**
No. Every applied change has one of two tags so that you can accept selectively:

| Tag | Meaning | Your position |
|---|---|---|
| `[REQUIRED]` | Fixes something broken, such as a parameter that errors on the target model | The breakage remains without it |
| `[TUNE]` | A judgment call that improved the score | You can reasonably decline it |

**How do I judge a `[TUNE]` change?**
Read the reason next to it. The report lists what is applied to the codebase at the end of the loop, each item with the one-sentence "why" from `change.md`, the note written for that round's edit. You are relying on these sentences to decide on a merge, so ask for more when one reads like "reworded the system prompt."

**Quality is up, but the bill or the response time still bothers me. What now?**
Because this run's goal was neither cost nor latency, the report should name a follow-up. For spend it is `/claude-api cost-optimize`, and for speed it is `/claude-api latency-optimize`. Each uses the same eval to check that quality holds.

**Why not just run more hill-climb rounds?**
The workflows begin in different places. A hill-climb starts from the eval's failures. The two optimize workflows start from where the money goes or where the time goes, which is the question you are now asking.